Golden answers, a short rubric and an automated checker are the three preferred ways to grade outputs in a minimal Claude API cost eval, a small frozen test set for comparing configurations. Golden answers are diffed against each output. A rubric is scored by a person. A checker confirms that tests pass, JSON validates or required fields are present. Choose whichever is cheapest for the workload. A model-graded judge is acceptable when nothing cheaper exists, and it is API spend that needs approval.